`context_window` is an object in the JSON that Claude Code writes to stdin for a status line script, the shell command whose output fills the customizable bar at the bottom of Claude Code. The object describes the live context window as of the most recent API response. Two of its fields, `total_input_tokens` and `total_output_tokens`, are combined totals for the tokens currently in that window. Until the first API response arrives, each of them is `0`.